One compaction threshold can cover all models in Claude Code without setting each one separately. Adding `"autoCompactWindow": 200000` to a settings file, for example `~/.claude/settings.json`, gives every model an auto-compact window of 200,000 tokens. If one model seems to ignore it, check whether `/autocompact` was run on that model, since a per-model window saved by the command takes precedence over this key within the same file.